The Hebbia case study, Anthropic's customer story about an AI platform for knowledge work that runs on Claude, argues that traditional retrieval methods fall short as the volume of data grows exponentially. It names RAG, an approach based on retrieving relevant text, as its example. In the case study's view, these methods are unable to handle the nuance, context and scale that meaningful insights require.